**Taking a session's token away from its worker**

A worker's token for a self-hosted Claude Managed Agents session can be ended by acting on the session's entry in the environment's queue, called its work item. As an administrator, force-stop that item. In the Python SDK the method is `client.beta.environments.work.stop`, called with your own IDs in place of these samples:

```python
client = Anthropic()

work = client.beta.environments.work.stop(
    "sesn_local_011CZkZAtmR3yMPDzynEDxu7",
    environment_id="env_local_01595EKxaaTTGwwY3kyXdtbs",
    force=True,
)
print(work.state)
```

Confirm success by seeing `stopped` in `work.state`, and expect a `404` error if the session was deleted.